**Contract tiers in integration-management**

`integration-management`, a post-closing M&A skill in Anthropic's claude-for-legal repository, sorts a deal's contracts into four tiers. Tier 1 is a Required Consent, tier 2 is material and consent-required, tier 3 has a change-of-control (CoC) provision, and tier 4 auto-assigns. Each contract is also given an assignment mechanism, and the tracker notes where the contract list came from.

```yaml
source: "[repository / manual-upload / disclosure-schedule]"
```

```yaml
assignment_mechanism: "[auto-assign / consent-required / coc-provision / silent]"
tier: 1   # 1=Required Consent, 2=material+consent-required, 3=CoC, 4=auto-assign
```